**Q: I've got a folder of short prompts like "make a landing page" that I wrote for an earlier Claude generation. What should I rewrite first for the current models?**

Begin with specificity. Current Claude models, which include Claude 4.6 and later and Claude Haiku 4.5, should be told exactly what you want to see in the output, so describe the page you have in mind instead of only naming it. Next, request particular features outright. If the page should have animations or interactive elements, put that in the prompt in plain words. A rewrite could read: "Make a landing page with a hero section and a pricing table. Add animations as sections appear, and make the pricing table interactive."